**Why `max_tokens` didn't bound my Claude tool loop**

*I set `max_tokens` expecting it to limit my whole agent run. The run used many times that. Then I lowered it and answers got truncated. Help?*

Both results follow from how the Claude API applies it. `max_tokens` is a hard limit on thinking and text together, for one request. A tool loop sends many requests, and each has its own limit, so the run's total can far exceed the number you set. Lowering it too far cuts off the answer, because thinking draws from the same allowance.

For the run as a whole, use a task budget, which tells Claude how many tokens the agent loop has. Treat it as pacing: it is a target, not a cap.